If an AI agent has no firm walls between its conversations, corrupted context picked up in one of them can carry into later ones, and a session that has been compromised can access data left by previous sessions. The control that addresses both problems is a set of strict boundaries separating each session and each user. Anthropic's guide "Zero Trust for AI Agents" calls this control memory isolation and lists it among the measures for safeguarding agent memory.